Finishing an edit in a Claude Slides deck takes different keys for a text box and for a table. In a text box, which you open with Return (Enter on Windows) and which puts the cursor after the last character, either Escape or Tab ends editing and keeps what you typed. Inside a table, Tab and Return (Tab and Enter on Windows) go to the next cell, so neither one ends editing. The keys that leave a table are Escape and Cmd+Return on Mac, or Escape and Ctrl+Enter on Windows.